Priya runs IT for a logistics firm of several hundred people. Staff have started connecting AI assistants to internal tools through Model Context Protocol (MCP) servers, and each person approves each server separately. She wants her team to decide who reaches which server, using the login system the company already runs.

The fit is MCP's Enterprise-Managed Authorization extension, identified as `io.modelcontextprotocol/enterprise-managed-authorization`. It lets an organization control access to MCP servers centrally through its existing identity provider (IdP), the system that handles corporate logins. Priya's IT or security team manages access policies in one place, and employees stop authorizing servers one by one. An MCP client that supports the extension declares it in the per-request capabilities inside `params`:

```jsonc
"_meta": {
  "io.modelcontextprotocol/clientCapabilities": {
    "extensions": {
      "io.modelcontextprotocol/enterprise-managed-authorization": {},
    },
  },
},
```